Looking for a Claude Code cloud scheduled task in a Claude Enterprise organization's transcripts turns up nothing unless the task belongs to a project in the new projects experience. The same condition holds for every Claude Code cloud session, although these run on cloud infrastructure and not on the user's machine. The limit follows from the scope of the Compliance API remote session endpoints, which return only Cowork, Claude Tag, Claude Duet, and new projects experience sessions.